Pre-selecting a branch such as main for a new Claude Code session in the Claude mobile app (iOS or Android) is possible only when the same link also names a GitHub repository through `repo`. Choosing a branch is not mandatory, and the whole link depends on the account having access to Claude Code. In a `claude://code/new` link, the parameter that holds the choice is `branch`, as in `repo=anthropics%2Fclaude-code&branch=main`.